**`autoCompactWindow` in Claude Desktop on third-party providers**

`autoCompactWindow` is the setting that admins can use to change the auto-compact window. Claude Code 2.1.352 (December 17, 2026) changed that window to 500K for Sonnet 5.5 and Haiku 5.5 in Claude Desktop's Claude tab on third-party providers. Before the release, the window for those models was 1M.